**Q: I assumed Office always logs add-in errors, so I went looking for entries after last week's Claude for M365 hang. Nothing was recorded. What gives?**

Office does not record these events by default. The Office Telemetry Log can list add-in CPU events and runtime error events, such as "Add-in used too much CPU" and "Add-in encountered runtime error," but it records them only after you turn on the `EnableLogging` policy. If the policy was off last week, the log did not capture that hang.

Turn on `EnableLogging` so that later events are recorded. For the earlier incident, use Reliability Monitor, Event Viewer, Windows Error Reporting files, the Claude transcript, and your OpenTelemetry collector if you configured one. The Telemetry Log exists on Windows only.